# Briefing: What Task 4 of the Initiating-Coverage Skill Delivers

**Subject.** Task 4 (Chart Generation) is a step of the initiating-coverage equity research skill in Anthropic's `anthropics/financial-services` repository. Its deliverable is a package of chart images plus an index.

**Chart count.** At least 25 required charts must be produced. Up to 10 optional charts can follow, for a maximum of 35.

**Mandatory charts.** Four of the 25 must be present: chart_03 (Revenue by Product, stacked area), chart_04 (Revenue by Geography, stacked bar), chart_28 (DCF Sensitivity, a heatmap; DCF means discounted cash flow) and chart_32 (Valuation Football Field). The task's workflow file calls them critical for the report's valuation and financial analysis sections.

**Number allocation.**

| Numbers | Status | Content |
|---|---|---|
| 01-18 | Required | Stock price, revenue, company overview, milestones, org structure, products, customers, margins, free cash flow, operating metrics, scenarios, market size, competition |
| 19-27 | Optional | Reserved, used if created |
| 28-34 | Required | DCF sensitivity heatmap, DCF waterfall, trading comps scatter, peer multiples, football field, price target scenarios, historical valuation multiples |
| 35 | Optional | Reserved, used if created |

**File specification.** Every image is a lossless PNG on a white background, rendered at 300 DPI (dots per inch) for print quality. Width is 6-10 inches, the standard size for Word embedding, and the file must be ready to embed in Word immediately.

**Packaging.** The last step bundles the images into `[Company]_Charts_[Date].zip`. That archive also contains `chart_index.txt`, a single text file listing all charts with descriptions and categories.